After a laptop theft, an engineer at a meal-planning app investigates a stolen admin credential for the company's Claude Console organization. Her search of access events shows little, though she suspects the key was used to manage the organization.

Her query used `activity_types[]=compliance_api_accessed`, and that filter hides what she is after. When an Admin API key calls the Admin API, the Compliance API's Activity Feed records those calls under other activity types.

A second pass finds them. She calls `GET /v1/compliance/activities` without the filter, then keeps the activities where `actor.type` is `admin_api_key_actor` and `actor.admin_api_key_id` matches the stolen key.

The identifier needs care. The `admin_api_key_id` value has a different prefix from the key's `api_key_id`, which is the ID used with `api_actor` activities in the first pass. Comparing against the wrong one would miss the Admin API calls.